Some qualities of a Claude app's output, such as readability, take judgment to assess, and an eval should grade them with a method able to supply it, even if that costs more. Price still counts: among the methods that really measure the property of interest, the least expensive is the one to take. The mistake to avoid is letting savings decide on behalf of a code-based test that cannot see the quality in question. Such a code-based test, like exact match or schema validation, is called a programmatic check.